**Claude Science: plugins, skills and connectors**

Claude Science, which you turn on in Claude, is a set of plugins. Each plugin can bring two kinds of things. Skills are sets of instructions that Claude loads when a task calls for them. Connectors let Claude use an outside service. A skill therefore gives Claude directions for doing a kind of work, while a connector gives it a way to use a service beyond Claude.